**If I join all the Managed Agents preview deltas together, do I get exactly the final message text?**

You get the beginning of it, and sometimes all of it. Live previews in Claude Managed Agents stream partial assistant text as `event_delta` events ahead of the complete, buffered `agent.message` event. The guarantee is this: concatenate `delta.content.text` in arrival order, keyed by `(event_id, index)`, and the result is a prefix of `content[index].text` in the buffered event. It can fall short of the whole text, because the server may shed deltas under load. What you have displayed therefore matches the start of the final message, but the ending may be missing. When the buffered event with the same `id` arrives, drop your accumulated text and render that event's content.